Step 2 of business-pulse, a skill in Anthropic's small-business plugin, computes three metrics. AR aging (accounts receivable aging) groups open QuickBooks invoices by days since the due date into 0–30, 31–60 and 61+ buckets. Pipeline coverage is the HubSpot weighted pipeline divided by the monthly revenue target. Revenue trend compares this month's QuickBooks revenue with the prior month, or compares 7-day PayPal/Square sales with the prior 7 days.